Amara designs a team dashboard at an architecture firm. It should show when each Claude workspace was set up, mark the ones that have been retired, and tint every row with the same color people already see in Anthropic's Console.

Three read-only attributes of the `anthropic_beta_workspace` data source, part of the Anthropic Terraform provider (public beta), cover this. `created_at` is an RFC 3339 datetime string giving when the Workspace was created. `archived_at` is also an RFC 3339 datetime string, giving when the Workspace was archived, and it is `null` if the Workspace is not archived, so Amara can treat a non-null value as her "retired" flag. `display_color` is the hex color code that represents the Workspace in the Anthropic Console, which she can use directly for the row's tint.